**A flat four-field schema is easy enough, but mine has lists and objects inside objects. Does Anthropic publish a bigger Java sample for raw-schema structured outputs?**

It does. The `anthropic-sdk-java` repository, home of the Claude Java SDK, includes `StructuredOutputsRawExample.java`. This longer example of structured outputs (responses that follow a JSON schema sent with the request) uses a raw schema, and it builds one that is nested and contains arrays and descriptions. You can read it here:

https://github.com/anthropics/anthropic-sdk-java/blob/main/anthropic-java-example/src/main/java/com/anthropic/example/StructuredOutputsRawExample.java

When you adapt it to your own nested schema, set `additionalProperties` to `false` on every object, inner ones included, and remove unsupported schema features, since the API answers those with a 400 error.